**More than twice the opportunities, about five days faster**

A conversion rate to opportunities more than twice that of leads from the old Contact Sales form, and deals closing about five days sooner, are the figures that Anthropic sales development leader Carl Johnson gave on September 30, 2026 for one group of customers. The group consisted of those escalated to Anthropic's sales team by an agent that, by his account, conducted thousands of conversations daily at all hours. That agent is the Claude-powered buying agent that Anthropic built for inbound sales.